# One deprecation notice, several replacements

A single Anthropic deprecation notice sometimes covers more than one Claude model. The models share a deprecation date, when they stop being recommended, and a retirement date, when requests to them begin to fail. They do not necessarily share a replacement, because the recommendation is given for each model ID.

The notice of January 21, 2025 named three models: Claude 2 (`claude-2.0`), Claude 2.1 (`claude-2.1`) and Claude Sonnet 3 (`claude-3-sonnet-20240229`). All three were retired on July 21, 2025. The two Claude 2 models carry no Opus or Sonnet label, yet their recommended replacement is an Opus model, `claude-opus-4-8`. Claude Sonnet 3 points elsewhere, to `claude-sonnet-5-5`.

The notice of April 14, 2026 split the same way. It covered Claude Sonnet 4 (`claude-sonnet-4-20250514`) and Claude Opus 4 (`claude-opus-4-20250514`), and both were retired on the Claude API on June 15, 2026. An application still naming Claude Sonnet 4 should move to `claude-sonnet-5-5`, while one naming Claude Opus 4 should move to `claude-opus-4-8`.

The reverse pattern also occurs, with separate notices leading to one replacement. Claude Opus 4 shares `claude-opus-4-8` with two Opus models that were announced on their own:

- Claude Opus 3 (`claude-3-opus-20240229`) was deprecated on June 30, 2025 and retired on January 5, 2026.
- Claude Opus 4.1 (`claude-opus-4-1-20250805`) was deprecated on June 5, 2026 and retired on August 5, 2026.

These dates apply to Anthropic-operated platforms. Partner-operated platforms, such as Amazon Bedrock, set their own schedules.